**Staging in the social-content-engine skill**

Anthropic's Small Business plugin, kept in the anthropics/knowledge-work-plugins GitHub repository, includes a skill called social-content-engine. Its instructions on publishing rest on one rule: Claude stages a social post and never publishes it. A staged post is one that has been scheduled or prepared but has not gone live, so the business owner keeps control of go-live and can still edit or cancel it.

The skill ranks two ways of staging. Its first choice is HubSpot social staging, open to owners on HubSpot Marketing Hub Professional or higher, which places a scheduled post in the HubSpot campaign queue. The second choice is a scheduling CSV, for owners who have no HubSpot account or whose HubSpot plan is not Professional; the owner imports the file into Buffer, Later or another tool.

Three checks come before anything is staged, whichever path runs.

The first concerns time. A content calendar built weeks ago goes stale quietly, so Claude compares every scheduled time with the present and raises any that have passed. The skill's sample wording is: "The Jul 8 post date has already passed. Skip it or move it?"

The second concerns images. Each asset URL has to be a permanent export URL. A thumbnail from an autofill response does not qualify, because such thumbnails expire in minutes and end up attached as broken images.

The third concerns text. The caption that gets staged must be the approved one. A later edit that skipped the skill's Checkpoint 3 is not to be used.